A developer who registers a Claude Managed Agents webhook endpoint in the Console picks the event types it should receive, one `data.type` at a time. Sessions, vaults, agents, deployments, environments and memory stores all have types to choose from. A few nested objects emit nothing at all and so offer no type: individual memories, memory versions, and the self-hosted work items of an environment. A design that waits for a webhook about a self-hosted work item will wait indefinitely.